**Claude in Microsoft Foundry: can we get zero data retention?**

Possibly, under three conditions. Legacy zero data retention (Legacy ZDR) is available on Claude in Microsoft Foundry to eligible customers, it has to be requested, and the request is subject to Anthropic's approval. Asking for it therefore doesn't guarantee you'll receive it.

As for what you'd be getting: Anthropic is the data processor for Claude in Microsoft Foundry, and under Legacy ZDR it does not store customer prompts or responses at rest after the API response is returned, except where needed to comply with law or combat misuse. For the most current word on which products and features are ZDR-eligible, check your contract terms or ask your Anthropic account representative.